Grace leads a backend team and wants a second look at new code that cannot alter it. Writing "please don't edit" in a prompt is only a request.

A custom subagent in Claude Code, a delegated helper defined in `.claude/agents/`, solves this. Given only `tools: Read, Grep, Glob`, it can't edit anything, and Claude Code enforces that limit. Grace creates `.claude/agents/reviewer.md`:

```markdown
---
name: reviewer
description: Reviews changed files against the spec they were built from. Use after implementing a feature, before opening the PR.
tools: Read, Grep, Glob
---
You're reviewing code you didn't write. Compare the changed files against the spec you're given,
check that every requirement is implemented and the listed edge cases have tests,
and report only the gaps that affect correctness. Skip style.
```

The `description` says when to use it, and instructions follow the frontmatter. She then prompts `have the reviewer compare the rate limiter against SPEC.md`. The gaps return to her session, where Claude can fix them.